A strategy consultant has to explain to a client how a shifting market will affect buyers, staff, shareholders and vendors. Her script asks a language model about each group in turn, and she waits for every answer before the next request begins.

The Claude Cookbook notebook "Basic workflows", published by Anthropic on December 19, 2024, covers this case in Python. Its second example demonstrates the parallelization workflow, meaning that independent subtasks are distributed across multiple LLM calls and processed concurrently. The demonstration is a stakeholder impact analysis: Customers, Employees, Investors and Suppliers each get their own analysis, with the calls running concurrently through the notebook's `parallel()` helper.

She can study the example to learn the pattern and swap in her client's groups. The notebook states that its implementations are samples meant to demonstrate core concepts, not production code, so she should not ship the example as it stands.